# Postmortem: input costs rose after a recipe assistant added "modes"

**What happened.** Our recipe assistant on the Claude API uses prompt caching, which lowers processing time and cost by reusing a prompt prefix cached from a recent request. We run automatic caching: one top-level `cache_control` field, with the cache breakpoint landing on the last cacheable block and advancing as the chat gets longer. After we shipped "baking mode" and "shopping mode", costs climbed in any chat where a user switched modes.

**How we found it.** Cache diagnostics compares a request with the previous one and reports where the prompt prefix changed. On mode switches it pointed to the top-level system prompt and the tools array, both of which our new code rewrote.

**Fixes.** Claude Platform has a cache-preserving way to make each kind of change that our modes need:

| Change needed | Feature now used |
| :--- | :--- |
| New standing instruction | A mid-conversation system message, which leaves the top-level system prompt and the cached prefix before it untouched |
| Different tools per mode | Mid-conversation tool changes, which offer or withdraw tools with the tools array left as it is |
| More or less thorough answers | Per-message effort, a per-message `output_config` that sets the effort level for later turns |

**A related cleanup.** Our "answer this one in metric units" button is meant to affect a single reply. It now sends a turn-scoped system message, a type of mid-conversation system message that stops applying at the next user message. The message stays in the history afterward, where it renders nothing and adds no input tokens.